Adding an interest line made a junior banker's spreadsheet warn that its formulas refer back to themselves. The debt schedule in `formulas.md`, the formula reference of the 3-statement-model skill in the model-builder plugin of Anthropic's anthropics/financial-services repository, gives the roll-forward and two ways to deal with the loop:

```
Beginning Debt Balance
+ New Borrowings
- Repayments
= Ending Debt Balance

Interest Expense = Avg Debt Balance × Interest Rate
  (Use beginning balance to avoid circularity, or iterate if circular refs enabled)
```

Ending debt is beginning debt plus new borrowings less repayments, and interest expense is the average debt balance times the interest rate. To avoid circularity, the banker can apply the rate to the beginning balance; if circular references are enabled, he can iterate. With beginning debt of 1,000, no borrowings, repayments of 200 and a 5% rate, the average balance of 900 gives interest of 45, and the beginning balance gives 50.